**Memo to the finance team: what the Claude cost export does and doesn't show**

Our weekly export reads `GET /v1/organizations/analytics/cost`, part of Claude Platform's Usage and Cost Analytics API (beta). Please keep four points in mind when you use it.

1. **The unit is cents.** Each row has two money fields, both decimal strings. `list_amount` is the list price. `amount` is the cost once discounts are applied, and before any credits are. A value of `"12500"` is $125.00.

2. **The breakdown columns have changed.** Sheets built on the legacy `cost_report` may expect a `description` grouping, which this endpoint doesn't have. It can split cost by `cost_type` and `token_type` instead. Those two splits come in addition to the five `group_by[]` dimensions that a request may use, and the extra rows that they add don't count toward `limit`, the number of rows requested per page.

3. **Priority Tier is under-represented.** Requests made under a Priority Tier commitment contribute zero token cost here, and the commitment fee isn't included anywhere in this data. The traffic itself is visible on `GET /v1/organizations/analytics/usage`, labeled `service_tier: "priority"`. The legacy `cost_report` omits Priority Tier costs too, so it can't fill the gap.

4. **The invoice is the record of what was billed.** We set each export's `ending_at` at or before a `data_refreshed_at` timestamp that an earlier response returned, which is how to get stable results. Even so, a month that has closed can still be revised.